Volunteers at a tool-lending library photographed returned items, and a check-in bot built on Claude Haiku 3.5 updated the loan records through tool calls. In early 2025 the bot worked from typed descriptions alone, so someone had to write "orange cordless drill, chuck missing" for every photo.

The Claude Platform release of February 24, 2025 brought two changes relevant to this bot. First, Anthropic added vision support to Claude Haiku 3.5, enabling that model to analyze images. The photos could go to Claude Haiku 3.5 itself, and the typing step could be dropped.

Second, the release included a token-efficient tool use implementation, described as improving overall performance when using tools with Claude. That concerned the other half of the job, the tool calls that updated records. It was documented under Tool use with Claude.